# Questions people ask when adding their first Claude connector

A connector links Claude to an outside app or service so that Claude can find information there and take actions for you.

**Is a Claude account enough?**
You need two things: a Claude account signed in at claude.ai or in the Claude desktop app, and an account with the service itself. The service's provider runs it and may require its own account or paid plan. With some connectors, you can sign up using your Claude account during the connection.

**How do I find a particular service in the Connectors directory?**
Select **Discover** if it is shown. From there, enter the service name in the search box or browse by category, and select a connector to open its page.

**Do listings carry any kind of label?**
Yes. Each one is marked Verified or Community.

**Claude asked "How do you want to sign in?" Which option fits?**
**Continue with Claude** uses your Claude account, both for signing up and for signing back in. **Use a different login** covers every other login.

**Why does Claude ask permission in a chat after I have connected?**
Claude can request your approval before using one of the connector's tools, meaning the actions it can take in the service. Select **Allow once** to let it continue. Select **Always allow** and the prompt is skipped for that tool from then on.

**Can I undo Always allow?**
Yes. The choice can be changed later under the connector's tool permissions.